**Surely a default-valued sampling parameter is the same as not sending it?** Our config layer fills in `temperature` on every Claude API request, always at the default.

That depends on the model. Claude Opus 4.7 and later look at whether the field is present: any request carrying `temperature`, `top_p` or `top_k` gets a 400, even when the value is the default. Claude Sonnet 5.6, Claude Sonnet 5.5, Claude Sonnet 5 and Claude Haiku 5.5 look at the value, and reject these parameters only when it differs from the default.

That distinction applies on API version `2023-06-01`. On `2026-10-21`, all three parameters are rejected on every model. Have your config layer omit the field, which avoids the error in each of these cases.